**Q: I want to write down my own rules for using AI as a student. What should a document like that cover?**

The AI Fluency for Students course on Claude Academy calls this a personal AI collaboration policy and encourages every learner to create one. It suggests that the policy include four elements:

- When you will engage with AI, and when you won't.
- How you will use AI for learning.
- Your transparency commitments, which relate to being honest about AI's role.
- Your strategies for keeping your skills sharp.

The policy is meant to reflect your own values. Lesson 5 of the course, "Being the human in the loop," includes an exercise for developing a thoughtful, practical policy that you will actually follow.